**Does a tool schema show up in Claude's token count? Python, client tool, code please.**

It does, as long as you pass the client tool's definition in the `tools` argument of `client.messages.count_tokens`:

```python
client = anthropic.Anthropic()

response = client.messages.count_tokens(
    model="claude-opus-5-6",
    tools=[
        {
            "name": "get_weather",
            "description": "Get the current weather in a given location",
            "input_schema": {
                "type": "object",
                "properties": {
                    "location": {
                        "type": "string",
                        "description": "The city and state, e.g. San Francisco, CA",
                    }
                },
                "required": ["location"],
            },
        }
    ],
    messages=[{"role": "user", "content": "What's the weather like in San Francisco?"}],
)

print(response.json())
```

Anthropic's run of this request on `claude-opus-5-6` returns `{ "input_tokens": 403 }`. The definition has a `name`, a `description` and an `input_schema` describing the arguments. This works for client tools and the advisor tool; other server tools, such as web search, cause an error on the token counting endpoint.